Halfway through preparing a host for a museum's exhibit-guide service, a developer decides that the machine should obtain its tunnel credentials automatically, but he cannot tell where to switch that on.

With MCP tunnels on Claude Platform (research preview), this is called programmatic access: the setup component authenticates through Workload Identity Federation. Where he enables it depends on who creates the tunnel.

- If he creates the tunnel himself in the Claude Console, he turns on **Set up programmatic access** while creating it.
- If he lets the setup component create the tunnel, he creates the federation rule directly on the Console's Workload identity page, `platform.claude.com/keys/workload-identity`.

In both cases he records the federation rule ID (`fdrl_...`) and his organization ID, since the setup component needs both. The host must also have an OIDC identity provider, such as a cloud VM metadata server or SPIFFE.